**Q: I'd love a bit of a zoom-in, zoom-out feel in my QuickDesign avatar video, but I don't want to pay for edited images. Any option for that?**

The framing-progression transition style is designed for that request. In the UGC video pipeline of the QuickDesign skill (anthropics/claude-plugins-community), this style uses the same source image for every segment, and the middle segment gets an explicit "Medium close-up framing" line. The closer middle segment gives the zoom-in/out feel without any image edits. The style is opt-in only, so you need to ask for it. The pipeline's default is plain talking-head UGC with a single reference image, and its other alternative, angle-cut, does require edited reference images made with nano-banana-2.